A teacher of a student who cannot see printed diagrams reads a geometry question using only its words. None of the options can be shown to be right, and he is unsure whether the question or the answer key is at fault.

Gate A of Anthropic's k12-check-for-understanding skill has Claude write the strongest case for each choice and count those that survive. When none survives, the skill gives two explanations.

One is that a figure isn't described. If Claude can't tell which choice is correct from the stem (the question text), the choices, and the figure's `<title>`/`<desc>`, then a student who can't see the picture can't tell either. The fix is to give the figure its missing text and rerun the gate. The other explanation is that the key is wrong, and then the item needs reworking.